Sharing a single issuer between an `org:admin` rule and several `workspace:developer` rules has a side effect in Claude Platform's Workload Identity Federation (WIF): OAuth callers of the Admin API can no longer update that issuer. The restriction applies whenever an issuer backs a rule scoped to something other than `workspace:developer` or `workspace:inference`, which includes `workspace:manage_tunnels`. To keep the issuers of workspace-scoped rules editable by API, register a dedicated issuer for the bootstrap rule, the one through which a workload manages the federation configuration.